Did the AI's output work on the first attempt, or did it need rework to become usable? Learners answer that question in a single line for every task on their list of AI uses, going by gut feeling instead of lengthy analysis. The step belongs to Claude Academy's AI Capabilities and Limitations course, in the exercise titled "Mapping Your Current AI Use".